A people-operations manager at a Chicago analytics firm is adapting a one-page US offer letter for an engineer based in Manchester, England, and needs to know what is missing. According to the hiring-review skill in Anthropic's employment-legal plugin (GitHub repository anthropics/claude-for-legal), the UK has no at-will employment, the US arrangement under which either party can terminate without cause or notice. The skill says UK employees have statutory protections from day 1, with unfair dismissal protection after 2 years of service and automatic unfair dismissal for protected reasons from day 1.

It also says the offer letter must contain the written statement of particulars, which it cites as ERA 1996 s.1. Those particulars are pay, hours, notice period, holidays, pension, and disciplinary/grievance procedures. Claude is told to check that they are included and that the notice period meets the statutory minimum.